# Checklist: writing a safe CSV of consents and contracts

The integration-management skill in Anthropic's corporate-legal plugin (claude-for-legal repository) exports its post-closing M&A tracker to CSV. This checklist joins the column layout to the skill's defense against formula injection, in which cell text gets executed as a spreadsheet formula.

1. **Confirm the columns.** In these names, `pa` refers to the purchase agreement.

```
Consents:  id, counterparty, contract_type, required_consent, pa_deadline,
           status, assigned_to, obtained_date, notes
Contracts: id, name, counterparty, contract_type, annual_value,
           assignment_mechanism, tier, required_consent, pa_deadline,
           status, assigned_to, notes
```

2. **Identify outside text.** The skill regards counterparty-sourced text as attacker-controlled: party names, contract quotes, registered agent data and contract lifecycle management (CLM) exports. The defense applies to any cell whose text came from a document, a tool result or a user paste.

3. **Leave safe cells alone.** Headers that the writer controls and values that it computes are safe.

4. **Know the dangerous first characters.** A leading `=`, `+`, `-`, `@`, or whitespace such as a tab or line break, causes the cell to be read as a formula or breaks the row structure.

5. **Add the single quote before writing.** The entry `'=SUM(A1:A10)` appears as text and is not executed. Neutralizing cells before writing is required for Excel and Sheets output as well as CSV.

6. **Apply RFC 4180 quoting.** CSV output must also escape commas, double quotes and newlines embedded in a value.

7. **Never skip the defense.** The skill declares it not optional, reasoning that a file which fires a macro or exfiltrates data via DDE (Dynamic Data Exchange) on being opened in Excel is a supply-chain attack on the user.